**The skill directory root as the base for paths in Agent Skills**

The skill directory root is the starting point for every relative path that an Agent Skill uses to reference its bundled files. The agent resolves these paths automatically, which makes absolute paths unnecessary. Support files such as `references/*.md` follow the same convention as the `SKILL.md` instruction file: a script execution path in one of their code blocks is relative to the skill directory root, since that is where the agent runs commands from.

```bash
python3 scripts/process.py --input results.json
```